**`tool_definition` in a `tool_addition` block (Claude API, beta)**

A `tool_definition` carries a full tool definition inside a `tool_addition` block, which lets an application redefine a tool partway through a conversation. It requires the beta header `inline-tools-2026-09-15`. The block goes in a `{"role": "system", ...}` message appended to `messages[]`, shown here in Python:

```python
{"role": "system", "content": [
    {"type": "tool_addition", "tool": {
        "type": "tool_definition",
        "definition": {
            "name": "get_weather",
            "description": "Call this when the user asks about current weather.",
            "input_schema": {"type": "object",
                             "properties": {"city": {"type": "string"}}},
        },
    }},
]}
```

From that message onward, the new definition replaces the earlier one named `get_weather`. The request's `tools[]` array stays exactly as it was first sent. Models that support the feature include Claude Opus 5.6 and Claude Sonnet 5.6, but not Claude Sonnet 5.